**I was hoping to match the output of `anthropic_beta_claude_tag_bundle_targets` against the channel IDs I already have from Slack. Is `slack_channel_id` the value Slack uses?**

It isn't Slack's value. In this data source from the Anthropic Terraform provider (`anthropics/anthropic`, public beta), `slack_channel_id` identifies the Slack channel the Bundle is attached to, but it holds the channel object's `id`, not Slack's `channel_id`. You can recognize it by its prefix, `slch_`. The attribute is a read-only String found on each entry of the `items` list, where every entry is a Bundle Target, the record of one Bundle attachment. Despite the attribute's name, don't treat its value as interchangeable with Slack's `channel_id`.